The Rivet Event-Driven API Orchestrator pattern, described in the partner-built Zoom plugin for Claude, is a Node.js backend with a five-stage architecture:

```text
Zoom Events -> Rivet webEventConsumer -> business logic -> Rivet endpoints.* -> Zoom APIs
```

Events from Zoom arrive first at Rivet's `webEventConsumer`. From there they pass to the application's business logic, which in turn uses Rivet's `endpoints.*` to reach the Zoom APIs. Rivet therefore appears on both sides of the business logic.